Hosts that set `CLAUDE_CODE_PROVIDER_MANAGED_BY_HOST` gained a way to supply model pricing in release 0.3.246 of the Claude Agent SDK for TypeScript. What the host supplies does not have the final say, since pricing set by an admin-managed settings source takes precedence over it. The host passes its value through the `managedSettings` option, under the key `modelPricing`.